Omar added a wide range, `>=1.4`, to a dependency of his Claude Code plugin, and now his plugin is disabled on load. The dependency comes from an `archive` source, and its manifest contains only a name.

For a dependency with an `npm`, `archive`, or `command` source, Claude Code checks the constraint against the `version` field in the dependency's own `plugin.json`. A `plugin.json` that sets no version satisfies no constraint, however wide, and a dependent plugin whose constraint isn't satisfied is disabled.

The dependency's manifest needs a version before anyone constrains it:

```json
{
  "name": "audit-logger",
  "version": "1.4.0"
}
```

With that version installed, Omar's entry `{ "name": "audit-logger", "version": ">=1.4" }` has a value to be checked against.